**`aws login` for Claude Code on Amazon Bedrock**

`aws login` signs you in through your browser with AWS Management Console credentials and yields temporary credentials that Claude Code can use for Amazon Bedrock. It requires AWS CLI 2.32.0 or later.

```bash
aws login
```

A session stays valid for up to 12 hours, and after that you run the command again. AWS's instructions for `aws login` describe the IAM policy that your identity needs.